**I tried sharing my Claude Code plugin's `vscode://` install link on GitHub and it just shows up as ordinary text. Did I format it badly?**

The formatting isn't the cause. On GitHub, the Claude Code VS Code extension's `install-plugin` link renders as plain text. When you share one there, put the URL in a code block:

````markdown
```text
vscode://anthropic.claude-code/install-plugin?plugin=code-review&marketplace=anthropics/claude-plugins-official
```
````

That example points to the `code-review` plugin in Anthropic's official marketplace, so replace the `plugin` and `marketplace` values with your plugin's. When someone opens the URL, VS Code launches or comes into focus, the chat panel opens, and the plugins dialog shows the plugin's scope choice. Nothing installs until they pick a scope.